The two-consecutive-misses rule ends prompt editing in an eval-driven Claude cost-reduction search. A miss is a prompt variant that does not beat the incumbent, the best prompt so far, by more than the noise band, meaning the run-to-run variation of the eval. Two misses in a row mean prompt work stops. A ceiling applies alongside the rule: about 3-4 prompt rounds for each model, even if two straight misses never occur.